**Q: Legal holds in litigation-legal: supported?**

They are, through one command in the Litigation Counsel Plugin (litigation-legal) from Anthropic's anthropics/claude-for-legal repository:

```
/litigation-legal:legal-hold [slug] [--issue/--refresh/--release/--status]
```

The `[slug]` argument identifies the matter, and the flag picks the action. Use `--issue` to issue a hold, `--refresh` to refresh one, `--release` to release one and `--status` to report on holds. The command writes a `.docx` file and updates the plugin's log of matters. As with everything else litigation-legal generates, its README treats the result as a draft for attorney review.